A curriculum writer needs each math question stored once, yet with two audiences in mind: the student who solves it and the teacher who needs a heads-up about where it gets hard. He wonders how one entry can serve both.

The math mapping for `differentiation.json`, the file written by Anthropic's `k12-lesson-differentiation` skill, does it with facets. Keys `shared.t1` through `tN` hold the core problem set shared by all tiers, with one task per key. Each task has two parts:

```
{teacher: "the difficulty and what to watch for, as a plain sentence", student: <the problem>}
```

The teacher facet is a plain sentence on the difficulty of the task and what to watch for. The student facet is the problem itself. The three worksheets pull their problems from these same keys and carry no teacher notes or look-fors.